An explicit cache breakpoint, meaning `cache_control` placed on an individual content block, is what a Claude pre-warm request (`max_tokens: 0`) needs. It belongs on the last block that the follow-up request also contains, typically the system prompt or tool definitions. Marking the placeholder user message instead keys the entry to that placeholder, and the follow-up won't hit it. Automatic caching, the top-level `cache_control` field, makes this very mistake by putting the breakpoint on the last block, which is the placeholder.

```python
system=[{"type": "text", "text": "You are an expert software engineer...",
         "cache_control": {"type": "ephemeral"}}],
messages=[{"role": "user", "content": "warmup"}],
```